Forwarding every line of a long job's output to Claude as soon as it appears would mean one Messages API request and one Claude response per line. An application avoids that by buffering: output that arrives between requests is collected, then sent together in one `tool_result` block that has the call's `tool_use_id` and `status: "running"`. This batching is the recommended way to send progress updates with async tools, the Claude Messages API feature that lets an application answer a slow tool call right away and report its results afterward.